**We want our own encryption key protecting our Claude data. Can I script the setup, and what's the order of operations?**

On Claude Platform, you can set up a customer-managed encryption key (CMEK) with three Admin API calls, made in this order:

1. Create the external key, the record that points to the key in your cloud key service.
2. Validate that external key.
3. Attach it to a workspace.

Check which product you are on first, because this sequence is the Claude Platform route. Claude Enterprise, Claude Platform on AWS, and Claude Models on Google Cloud (Anthropic managed) each have their own CMEK setup steps, and organizations on those products follow those steps instead.